Looking for Claude's thinking, or for the definitions of the tools it was offered, in a retrieved Cowork or Claude Code session turns up nothing, whether the session ran locally or in the cloud. On-device actions are absent too when they never reach the Claude API, because local sessions are recorded from the requests that arrive there. Sessions under zero data retention are missing altogether. These are boundaries of Compliance API session transcripts.